**Organizations and services for Claude on Google Cloud**

With Claude Models on Google Cloud (Google managed), there is no Anthropic organization at all. The service to enable on your project is the Agent Platform API, `aiplatform.googleapis.com`. With Claude Models on Google Cloud (Anthropic managed), in which Anthropic operates the Claude API, your project gets a new Anthropic organization, and the services to enable are covered in that offering's account setup steps.